# Troubleshooting: rejected requests to the Get Skill Usage endpoint

These entries cover errors from `GET /v1/organizations/analytics/skills`, the Claude API endpoint that reports per-skill usage for Claude Enterprise organizations to API keys with the `read:analytics` scope.

**A 400 appears after adding a sort to a grouped or filtered request.**

```http
GET /v1/organizations/analytics/skills?date=2026-03-10&group_by[]=user_id&order=desc
```

Sorting parameters conflict with some request shapes. Sending `order_by`, or `order` without `order_by`, returns 400 if the request also contains `group_by[]` or a filter on `product`, `rbac_group_id` or `user_id`. Remove the sort, or remove the grouping or filter. Where sorting is allowed, `order` (`asc` or `desc`) applies to `order_by`, or to the default sort field when `order_by` is omitted. Its default is `asc` for the endpoint's sort column and `desc` when `order_by` names a metric.

**A 400 appears on a sort with no grouping.** Check the field name. The supported values are `skill_name` (the default), `attributed_list_price`, `distinct_user_count`, `estimated_overage_spend` and `invocation_count`.

**A 400 follows `group_by[]=share_status`.** Grouping supports only `product`, `rbac_group_id` and `user_id`, with up to 100 entries. `share_status` works as a filter dimension but not as a grouping dimension.

**A 400 follows a new filter.** Each `filter[]` entry has the form `dimension:value`, and the dimension must be `product`, `rbac_group_id`, `share_status`, `skill_name` or `user_id`. The parameter holds at most 100 entries.

**The error concerns a recent date.** Usage data typically lags by 1 day, and the lag varies by query. The error names the latest available day, so retry with that day.

**A number changed between two successful calls.** This is expected behavior, since data may be revised by a few percent over the days after it first appears.